**The `/context` visualization in Claude Code 2.0.74**

`/context` is the Claude Code command that displays a visualization of context with token counts. Version 2.0.74, released December 19, 2025, improved that display in three ways. Skills and agents were grouped by their source, slash commands were shown, and the view was sorted by token count.